Clear failure, not a marginal miss, is what removes a single latency change from a Claude API workload's candidates. Falling below the quality bar or breaking the second-wait limit counts when the shortfall exceeds the measurement noise. Backfiring counts as well: a change aimed at some wait that measurably lengthens it is out. A single line records why, as it does for the other two statuses, "kept" and "can't tell". The measured latency search's word for this outcome is "dropped".